**From a repository to candidate edit sites**

Before reading a large harness line by line, it helps to have file and line numbers for code that might rewrite sent content: a sliced messages array, a re-signed URL, a tool result trimmed after the fact. Such edits cost reasoning on Claude API models with preserved thinking, Claude Haiku 5.5 among them. The candidates come from regex matching, so none is reported until the API's response or a diff of consecutive requests confirms it. They are produced by:

```text
python3 shared/preserved-thinking-migration/prefix_diff.py --scan path/to/repo
```